**I ported my Claude browser driver from Python to TypeScript and something is off: I defined `type` and a few other actions as class fields. Are there TypeScript-specific rules I missed?**

There are two, and your port runs into both. They apply to subclasses of `BetaAbstractBrowserToolset20260801`, the browser toolset class that is in beta in the Anthropic TypeScript SDK.

First, the `type` member has a different spelling in TypeScript: name it `type_`, with a trailing underscore.

Second, every member (each browser action your driver implements) has to be written as a method. Arrow-function fields are the wrong form, because the SDK finds members on the class prototype. Rename `type` to `type_`, then rewrite each arrow-function field as an ordinary method of the class.